# Questions and answers: what Claude Code sends

**Which setting turns off usage metrics and error reports?**
Claude Code controls these with environment variables. The three names are `DISABLE_TELEMETRY`, `DISABLE_ERROR_REPORTING` and `CLAUDE_CODE_DISABLE_NONESSENTIAL_TRAFFIC`.

**Do those variables have to be set in the shell?**
No. The shell is one option, and the `env` key of a Claude Code settings file is the other.

**How is the session survey turned off from a settings file?**
The key for that is `feedbackSurveyRate`.

**What does `attributionProject` send, and when?**
The key (Claude Code v2.1.305 or later) names a claude.ai Project so that an organization's usage reports can group usage under it. Reporting by Project takes a Claude Enterprise plan and eligibility for Project tags. The Project goes to Anthropic only if the person signed in with a claude.ai account, the session is not a cloud session, the variable `CLAUDE_CODE_ATTRIBUTION_HEADER` is not `0`, and Claude Code uses the Anthropic API provider itself. Cloud sessions follow a separate rule.

**Is the Project sent to Anthropic when Claude Code runs through a cloud provider or gateway?**
It is not. Sessions set to use Microsoft Foundry, Google Cloud's Agent Platform, Claude Platform on AWS or Amazon Bedrock miss the provider condition. So do sessions that go through a custom `ANTHROPIC_BASE_URL`, a Claude apps gateway or an LLM gateway.